A handle, in the "Ship Your First Managed Agent" workshop app, is a per-user name such as `ada-4f2c`. The app assigns one on first run and saves it in `.sre-state.json`; a user who prefers to pick one sets `SRE_HANDLE` in `.env`. Every agent, environment, skill and memory store the app creates carries the handle in its name, and where the API accepts metadata the resource is tagged with the handle too. Handles exist because a workshop room usually shares one API key.